`Local session not found.` and `Local sessions are not available.` share both a status code (404) and an error type (`not_found_error`) in the Claude Compliance API. The first concerns one local session, meaning a session run on a user's machine, that the key cannot read. The second means the local session endpoints are unavailable to the parent organization. Since status and type are identical, the message text is the only thing that separates them.